**Q: Plugin author here. Anything in Claude Code 2.1.327 that affects how permission hooks are evaluated or what ends up in MCP logs?**

There is one change for each. The `claude plugin eval` command now keeps its own deny rules over a plugin's permission hook, so the deny rules take precedence. It also flags calls that the hook let through.

MCP server logs now hold less detail about elicitation requests and hook answers. As of Claude Code 2.1.327, they record three things about each: the mode, the action and the field names. The full contents of those requests and answers are no longer recorded.